**How does the pia-generation skill wrap up its output? Does it just stop after the recommendation?**

No. The pia-generation skill, part of the privacy-legal plugin in Anthropic's claude-for-legal repository on GitHub, instructs Claude to close a Privacy Impact Assessment (PIA) with a next-steps decision tree. The tree follows the `## Outputs` section of the plugin's CLAUDE.md, the configuration file stored at `~/.claude/plugins/config/claude-for-legal/privacy-legal/CLAUDE.md`. It lays out the possible ways forward once the assessment has been drafted. The skill assigns the roles in one sentence: "The tree is the output; the lawyer picks." Claude's job under the skill is to present the branches, and the choice of which branch to follow belongs to the lawyer.